**Q: Am I right that Email List Growth - Automations.app has a skill for turning blog readers and YouTube viewers into subscribers?**

You are. The skill is `content-upgrades-and-newsletter-growth`. As described in the plugin's Claude marketplace listing, it grows an email list from five sources: search traffic, blog posts, YouTube descriptions, resource hubs and evergreen content, meaning material that stays useful over time. It works through relevant content upgrades, which are extras tied to the piece someone is already reading or watching, and through signup placements. On YouTube, the place the listing names specifically is the description.